# Claude Opus 5 and Claude Fable 5.2 side by side: limits, retention, thinking and price

| Property | Claude Opus 5 | Claude Fable 5.2 |
|---|---|---|
| Context window | 1M tokens | 1M tokens |
| Maximum output | 128k tokens | 128k tokens |
| Prompt caching minimum | 512 tokens | 512 tokens |
| `thinking: {type: "disabled"}` | Accepted at effort `high` or lower | 400 error at any effort |
| Legacy ZDR | Available | Only if Anthropic expressly authorizes it |
| Input, USD per million tokens | $5 | $8 |
| Output, USD per million tokens | $25 | $40 |
| Cache read, USD per million tokens | $0.50 | $0.20 |

The first three rows match, and so do two behaviors outside the table: both models take mid-conversation system messages, and both restrict prefill and sampling parameters in the same way.

The retention row can block access altogether. Legacy ZDR is a legacy zero data retention arrangement. Claude Fable 5.2 requires data to be retained for 30 days, and on the Claude API a request from an organization or workspace without that retention ends in a 400 `invalid_request_error`.

The thinking row affects how a workload is sized. Adaptive thinking, in which the model chooses when and how much to reason, cannot be switched off on Claude Fable 5.2. A workload that disabled thinking on Claude Opus 5 must remove that field and rely on lower effort levels to hold down token spend. Its `max_tokens` value deserves a second look, because an unchanged 128k maximum says nothing about whether a small `max_tokens` leaves room for thinking plus the response text.